**Q: I always end up adding labels halfway through a build and then chasing broken references for an hour. Does the dcf-model skill say anything about what order to lay out a sheet in?**

It sets a four-step order. The dcf-model skill in Anthropic's anthropics/financial-services repository tells Claude to write all headers and labels first, then all section dividers and blank rows, then the formulas using those locked row positions, and to test the formulas immediately after creating them. The skill compares this to construction: pouring the foundation and then building walls gives a stable structure, while doing it the other way round makes the walls collapse. Its Excel version is that adding headers first keeps formulas stable, and adding headers after writing formulas breaks them.